List Plugin Versions belongs to the beta organization Plugins API on the Claude platform. It returns the versions of one Plugin, which is identified by the `{plugin_id}` segment of the path, and it orders them newest first. The endpoint shares its path with Create Plugin Version but uses `GET` where the create endpoint uses `POST`.

```
GET /v1/organizations/plugins/{plugin_id}/versions
```